**Every review of a fork pull request needs its own comment**

A maintainer handling a GitHub pull request from a fork may expect new pushes to be reviewed after subscribing once. For forks, that expectation fails: every review wanted from Claude Code Review takes a new comment, regardless of an earlier `@claude review always`. After the contributor pushes more commits, someone with write access to the base repository posts this again:

```text
@claude review
```